Claude's file creation feature, which lets Claude create and edit spreadsheets, documents, slide decks and PDFs, was generally available for paid plans according to an update dated October 21, 2025. Anthropic added that update to its original announcement of September 9, 2025, when the feature was still a preview. The update said that general availability came with network and egress controls.